When the API refuses one of the images in a Claude Code conversation, for instance because it exceeds the size limit or the dimension limit of 8000 pixels on the longest edge for a single image, Claude Code lets you know the image is gone. The notice reads `API Error: an image in the conversation could not be processed and was removed.`